**Briefing: Gathering Context from Slack Before Answering a Question**

**Background.** The GitHub repository anthropics/knowledge-work-plugins contains a partner-built Slack plugin, and its slack-search skill gives guidance on finding messages, files, channels and people. Besides direct requests to locate messages, conversations, files or people, the skill applies when context must be collected before answering a question about what's happening in Slack.

**Approach.** One search is not treated as enough. The skill has the agent split a complex question into smaller searches in this order: search for the topic, then for specific people's contributions, then in specific channels.

**Choosing where to look.** The channel stage relies on location filters. Writing `in:channel-name` confines a search to one channel, and `in:<#C123456>` does so by channel ID. To leave a channel out, write `-in:channel-name`. Direct messages with one user are searched with `in:<@U123456>`. Both IDs are placeholder examples.

**After the results arrive.** The skill follows up on relevant messages with three reading tools:

- For any threaded message, `slack_read_thread` supplies the full thread context.
- For the messages around a result, `slack_read_channel` is called with `oldest`/`latest` timestamps.
- For a user ID appearing in results, `slack_read_user_profile` identifies the person.

**In sequence.** Asked how project X is going, an agent following the skill would search the topic, repeat the search for the people involved, and repeat it again with `in:channel-name`. It would then open the threads it found and resolve any unfamiliar user IDs before replying.